An administrator, Nadia, approved one partner's refund instructions in her company's in-house agent. Later a second partner's Model Context Protocol (MCP) server was connected, and its instructions appeared as already approved, because the approvals table stored only an address.

Under the MCP Skills Extension (SEP-2640, a Final-status proposal created 2026-04-23), a skill is a directory with a `SKILL.md`, and its URI is scoped to the server that serves it. Two servers that both serve `skill://refunds/SKILL.md` offer two unrelated skills.

A skill's identity is therefore the host's identity for the originating server paired with the `uri`. The host, here the in-house agent, MUST preserve both halves wherever a skill is recorded or addressed: the registry, persisted approvals, the cache, and any tool or path through which the model reaches it. None of these may be keyed on the `uri` alone, so Nadia's developers add the server identity to each.